When `something already exists at the memory store's path` appears in the log of a self-hosted Claude Managed Agents (beta) worker, the directory is either in use or left over from a killed worker. Check whether any worker still runs a session using that path. If so, leave the directory alone; that worker removes it once it finishes with the session. If not, remove the directory named in the log line, and accept that its unsynced edits are lost.